Claude Tag, which adds Claude to a channel in a team workspace like Slack, can be given access to information and data from other public channels. Direct messages (DMs) and private channels stay private. The organization chooses whether to grant the access to other public channels. Claude Tag is available for Team and Enterprise accounts.